**Briefing: the NetSuite Finance Analyst plug-in**

NetSuite Finance Analyst is a plug-in listed in the Claude plugin marketplace on claude.com, at https://claude.com/marketplace/plugins/netsuite-finance-analyst. Its listing sums up the purpose in one line: "Deliver Director-level finance analysis on live NetSuite data."

*What it works on.* The analysis runs on live NetSuite data. That condition applies to every kind of work the plug-in covers, from reports to narratives.

*What it needs.* The plug-in has one stated prerequisite, the NetSuite AI Connector Service, which the listing marks as required.

*What it covers.* According to the listing, the Director-level analysis includes:

- financial reporting;
- period-close activities, meaning the work of closing the books for an accounting period;
- three kinds of review: variance, aging and reconciliation;
- cash reporting;
- board-ready financial narratives with clear next actions.

In ordinary finance usage, a variance review examines differences between figures and a point of comparison, an aging review sorts balances by how long they have been outstanding, and a reconciliation review checks that records agree with one another.

*How the parts relate.* Two items on the list are reporting tasks, financial and cash. Three are reviews, and one concerns the close. The last item is written output, which the listing describes as ready for a board and as carrying clear next actions.